Only twelve label categories are still in use at a seed company, yet one long-lived Claude project has no room for another label. It also carries four labels from categories that were retired last year.

The limit comes from project tags in the Claude Admin API (beta, header `ce-project-tags-2026-10-09`). After a request that sets tags, a project can hold at most 16 tags, and tags whose tag key, meaning the category, is archived count toward the 16. Twelve current tags plus four archived ones fill the project.

Archiving doesn't block cleanup: the Admin API can still remove an archived tag key's value from a project. The developer reads the tags, removes one or more of the archived ones, and then has space for the new tag. Both paths are under `https://api.anthropic.com/v1/organizations/apps`:

```
GET  /projects/{claude_project_id}/tags
POST /projects/{claude_project_id}/tags
```